On October 7, 2026, an identity administrator hears that gateway sign-in settings have stopped being read on some laptops running Claude Desktop, while others work as before. All of them share a configuration containing `inferenceGatewayAuthScheme: "sso"` and no `inferenceCredentialKind`.

The difference is the app version. Claude Desktop v2.26454.0 (2026-10-06) deprecated `inferenceGatewayAuthScheme: "sso"` with no end date set, and named `inferenceCredentialKind: "interactive"` as its replacement. When `inferenceCredentialKind` is not set, v2.26454.0 and later keep reading the old spelling as `inferenceCredentialKind: "interactive"` after October 7, 2026. Releases before v2.26454.0 stop reading it on that date, which explains the affected laptops.

The administrator should move the managed configuration to the current spelling by setting `inferenceCredentialKind` to `"interactive"`. Updating the older laptops to v2.26454.0 or later also makes them read the original spelling again.